**Same 200-page handbook, dozens of cited questions a day. Must I base64-encode it into every Claude API request?**

No. Upload it once through the Files API and keep the `id` that the upload returns. Each later citation request can then point to the file by `file_id` in the `source` of a `document` block, which works for both PDF and plain text documents. With the Anthropic Python SDK:

```python
cited_response = client.messages.create(
    model="claude-opus-5-6",
    max_tokens=1024,
    messages=[
        {
            "role": "user",
            "content": [
                {
                    "type": "document",
                    "source": {"type": "file", "file_id": file_id},
                    "title": "Employee Handbook",
                    "citations": {"enabled": True},
                },
                {"type": "text", "text": "How many vacation days do we get?"},
            ],
        }
    ],
)
```

For the next question, reuse the same `file_id` and change only the text block.